# Dialogue: why not give every agent every skill?

Two engineers are planning a multiagent session in Claude Managed Agents, where skills are a beta feature under the header `managed-agents-2026-04-01`.

**Noor:** Remind me what a skill adds that the agent doesn't already have.

**Tomas:** Expertise in a particular domain. It's a reusable set of files with workflows, context and best practices, and it makes a general-purpose agent into a specialist. The agent picks it up automatically when the task makes it relevant.

**Noor:** If the agent chooses for itself, I could attach our whole library to all four agents.

**Tomas:** There's a ceiling of 500 skills per session. Duplicates across agents are removed before counting. If each of our four agents had the same 40 skills, the session would count 40, and if the four sets didn't overlap at all, it would count 160.

**Noor:** Either number is under the limit.

**Tomas:** It is, but there are two costs. Each skill adds instructions and metadata that help the model use it, and those take a modest share of the session's context window. Mounting more skills also makes the session's sandbox slower to start. The recommendation is to attach only what each agent needs for its task.

**Noor:** When do we make that choice?

**Tomas:** When we create each agent, since that's the point where skills are attached.

**Noor:** And what happens to the session record afterward?

**Tomas:** Sessions are stateful resources, so a transcript persists until we delete it. Managed Agents skills aren't eligible for zero data retention, or ZDR, apart from self-hosted Managed Agents under Legacy ZDR.